**`ip_not_in_allowed_range`**

`ip_not_in_allowed_range` is an error code that the Claude Admin API can return with status `403` for a project tags request (beta). It means that the request came from outside your organization's IP allowlist. Send the request from an allowed address. The code is given in `error.details.error_code`, unlike the `403` for a missing key scope, which has no error code.